Identical code for a theater's seating assistant runs in two workspaces. In one, the seating chart drawn by a remote tool arrives. In the other, with the same model, header and server, a short text notice appears where the chart should be.

Account settings are worth comparing next. The MCP connector (beta) lets the Messages API call tools on remote Model Context Protocol (MCP) servers, and `mcp-client-2026-11-21` turns on images from those tools. The API can still leave images out when the organization or workspace uses any of these:

- Customer-managed encryption keys
- Access Transparency
- Zero data retention

These are cases where omission can happen, unlike the cases where it always does, such as a tool error. The response continues with a `text` block in the image's place, so the assistant should test each block's `type` and be ready to describe seats without a chart.